# Design note: start, steer and stop controls for a Managed Agents console

Our internal console drives Claude Managed Agents sessions (Claude API, beta). Each control maps to an event posted to `POST /v1/sessions/{session_id}/events`.

**Start.** The goal form sends `user.define_outcome`, which sets an outcome for the agent to work toward. Because the agent begins work on receipt, the console sends the event only when the operator presses Start, never while a draft is being edited. The server generates an `outcome_id` and returns it in the echoed event. We store that value, since later `span.outcome_evaluation_*` events reference it and the console uses it to match them to the goal.

**Steer.** Standing instructions added mid-session go out as a system message event. It gives privileged context that applies to the turn it accompanies and to every subsequent turn, so the form labels it as lasting. It joins the session's system context as a `role: "system"` turn and leaves the top-level system prompt in place. The control is hidden unless the session's model accepts mid-conversation system messages.

**Stop.** Both stop buttons send `user.interrupt`, which pauses execution and returns control to the user. "Stop this thread" includes `session_thread_id` and affects that thread only. "Stop all" omits the field, which interrupts all non-archived threads in a multiagent session, or the primary thread alone in a single-agent one:

```json
{"events": [{"type": "user.interrupt"}]}
```

**Activity log.** The endpoint answers with a `BetaManagedAgentsSendSessionEvents` object, and its `data` array lists the successfully sent events. The log is built from that array rather than from the request, and the code handles `data` being absent because the field is optional.